**The four Google Cloud flags in `ant`**

`--google-cloud-project`, `--google-cloud-workspace-id`, `--google-cloud-location` and `--google-cloud-base-url` make up the `--google-cloud-*` family of global flags in the `ant` CLI. They hold the settings for Claude Models on Google Cloud (Anthropic managed). On that offering, these four are used in place of two other global flags: `--workspace-id`, which sends a workspace ID header, and `--base-url`, which overrides the API base URL.